A complete Claude message batch program in C# prints to the console, filters content blocks with LINQ and pauses between status checks, so its header imports `System`, `System.Linq` and `System.Threading.Tasks`. It also works with the client, message types and batch types of the Anthropic C# SDK. For those it imports `Anthropic`, `Anthropic.Models.Messages` and `Anthropic.Models.Messages.Batches`.

```csharp
using Anthropic;
using Anthropic.Models.Messages;
using Anthropic.Models.Messages.Batches;
using System;
using System.Linq;
using System.Threading.Tasks;
```